**How long personal data is kept depends on which kind of Claude product is used**

"As long as reasonably necessary" is the standard that governs personal data for someone on a Claude Free, Pro or Max account, including when that account runs Claude Code. The purposes and criteria behind that standard are laid out in Anthropic's Privacy Policy at anthropic.com/legal/privacy. A separate Anthropic Privacy Center article covers data retention for commercial offerings, for example Claude for Work and the Anthropic API.